`claude-opus-4-7` is the model ID that selects Claude Opus 4.7 on five platforms: the Claude API, Microsoft Foundry, Claude Platform on AWS, Claude Models on Google Cloud (Google managed), and Claude Models on Google Cloud (Anthropic managed). The identifier carries no prefix on any of these five. Amazon Bedrock is the exception, because its IDs for Claude Opus 4.7 add a prefix to this string.

```
claude-opus-4-7
```